An identity administrator is cleaning up her company's list of OAuth applications. Before removing one, she asks the infrastructure team which client and scope a stored MCP credential uses when it renews its access token.

The team can read this with the `anthropic_beta_vault_credential` data source in the Anthropic Terraform provider (public beta), which reads a credential stored in a vault. The refresh token configuration, if the credential supports token refresh, is at `auth.mcp_oauth.refresh`. Its read-only attributes are:

- `client_id`, the OAuth client ID used when refreshing the access token.
- `resource`, the OAuth resource indicator.
- `scope`, the OAuth scope for the refresh request.
- `token_endpoint`, marked Sensitive, the token endpoint URL used to refresh the access token.
- `token_endpoint_auth`, a set of nested attributes.

```hcl
output "refresh_client_id" {
  value = data.anthropic_beta_vault_credential.crm.auth.mcp_oauth.refresh.client_id
}
```